**Q: Which sampling knobs are safe to carry over from Claude Haiku 4.5 to Claude Haiku 5.5?**

Leave all three behind. On Claude Haiku 5.5, a Claude API request that includes a sampling parameter can return an error, and the fix is to omit these fields:

- `temperature`
- `top_p`
- `top_k`

It's a breaking change from Claude Haiku 4.5, so handle it as part of the migration. Look beyond the call site, too: a config file or preset that fills in one of these parameters still puts it in the request. The action to take is removing the fields altogether from anything sent to Claude Haiku 5.5.